`--include-nits` and `--include-pre-existing` are flags of Claude Code's `/code-review` command, available in v2.1.339 or later. The first shows nits, which are minor issues such as a misleading log message. The second shows pre-existing bugs, which were already in the codebase and which the reviewed change leaves as they were. Below `max` effort on Fable models and Claude Opus 5.5 or later, the review hides both kinds by default. You can pass one flag or both:

```text
/code-review --include-nits --include-pre-existing
```